**The two causes of "does not match the original refused request"**

The "does not match" error is a 400 `invalid_request_error` from Claude's fallback credit beta (`fallback-credit-2026-07-01`), returned when a retry tries to redeem a refusal's token:

```text
fallback_credit_token: request body (including render-shaping fields such as tool_choice/thinking) does not match the original refused request
```

In the first case, an appended partial response doesn't match or isn't accepted: keep the token and resend without the assistant message. In the second, a field, message or beta differs from the refused request: restore it, or retry without the token.